`cma-dispatcher`, the Kubernetes dispatcher for Claude Managed Agents, reads its configuration from the environment (one Kubernetes Secret) plus flags. Three variables are required and have no flag:

- `ANTHROPIC_ENVIRONMENT_KEY` holds the environment key.
- `ANTHROPIC_ENVIRONMENT_ID` names the environment the dispatcher serves.
- `ANTHROPIC_BASE_URL` is `https://api.anthropic.com` or a custom API base URL.

Every configuration flag takes its default from the `CMA_DISPATCHER_*` variable of the same name, so `-warm-pool` defaults to the value of `CMA_DISPATCHER_WARM_POOL`.